**`apt` skips the signature, so the administrator checks it**

A `.deb` that you download yourself gets no signature check from `apt`. For the offline Linux package of Claude Desktop on third-party (3P), that leaves verification to you. Use the internet-connected computer that holds the package and its signature file, with `gpg` at version 2.4.1 or later. Fetch Anthropic's signing key, import it, and require the signer `31DDDE24DDFAB679F42D7BD2BAA929FF1A7ECACE`:

```bash
curl -fsSLO https://downloads.claude.ai/claude-desktop/key.asc
gpg --import key.asc
gpg --assert-signer 31DDDE24DDFAB679F42D7BD2BAA929FF1A7ECACE \
  --verify claude-desktop-offline.deb.asc claude-desktop-offline.deb
```